**What does success look like when a chat delete goes through?**

*Question:* I'm writing a test fixture and would love a realistic sample. When the Claude API deletes a chat through the compliance route, is the body empty or is there JSON?

**Answer:** There is a JSON body. A successful call to the Delete chat endpoint, `DELETE /v1/compliance/apps/chats/{claude_chat_id}`, returns status 200 with a response like this:

```json
{
  "claude_chat_id": "claude_chat_abc123",
  "id": "claude_chat_abc123",
  "type": "claude_chat_deleted"
}
```

Here `claude_chat_id` identifies the chat that was permanently deleted, and `type`, an optional constant, confirms the deletion with the value `claude_chat_deleted`. The `id` field duplicates `claude_chat_id` and is deprecated, so have your test assert on `claude_chat_id`.